Permission policies carry beta status on every model that Claude Managed Agents supports. In the Managed Agents API they are always on. These policies (`auto`, `always_ask` and `always_allow`) decide which calls to the agent toolset, MCP toolsets and custom tools can run. Always on does not imply that each call gets checked, since a tool under `always_allow` runs without a check. The required beta header is `managed-agents-2026-04-01`.